An agricultural cooperative already runs a tool that reads Claude activity all day, and a developer is about to add a second tool that lists Claude projects. She assumes that a different URL and a fresh key will come with a fresh allowance.

The Claude Compliance API does not count that way. Its limit is 600 requests per minute for each parent organization, and one counter covers every `/v1/compliance/*` endpoint. Within each 1-minute window, it sums the calls made with Compliance Access Keys and with the Admin API keys of all linked organizations. If the first tool sends 450 requests in a window, 150 remain for the second.

A standalone Claude Console organization has no parent. There the 600 requests belong to the organization itself, and its Admin API keys share them. The developer should size both tools against that single total.